**My code throws when `error.details.unsupported` holds a string it has never seen. Is failing hard the right default?**

No. For the 400 `thread_unsupported_request` from message threads (Messages API beta, header `message-threads-2026-08-12`), treat an unrecognized `unsupported` value as "send without `thread`". Values you do recognize can trigger removal of that feature. In Python, where `error` is the parsed error object and `known` is the set of values you handle:

```python
def next_step(error, known):
    feature = error.get("details", {}).get("unsupported")
    if feature in known:
        return "remove feature"
    return "send without thread"
```

Without `thread`, the request is an ordinary Messages API call, so it needs the full conversation from your own copy, plus `system` and `tools`.